**One DELETE per resource has always worked for us. Why would a project need more than a single request?**

The number of sessions is the reason. In the new projects experience, the Compliance API's Delete project endpoint (Claude Enterprise only) removes a project together with its remote sessions, attachments and the memory Claude keeps for it, and a project with many sessions can take several calls. A call can return a 429 or a 503 with no error code after deleting only some sessions, which stay deleted. Plan to repeat: back off after a timeout or 5xx, and wait at least `retry-after` seconds after a 429. Stop if the response has `x-should-retry: false`. A 200 means the project is gone.